Subscribers on a Pro, Max, Ultra, Team, or Enterprise plan can ask Claude questions about their company's data and get dashboards, data stories, short videos, or letters back through Claude Data. The beta label applies to two parts of it: certified queries (queries approved by a data team for Claude to reuse) and live sharing (showing colleagues results that run on one person's access to a data source).